A warehouse systems lead needs to switch the scanning software her pickers use, and her director wants the proposal in writing, with the risks and a way back if it fails. The change-request skill in Anthropic's Operations plugin produces that document. It lives in the GitHub repository anthropics/knowledge-work-plugins, at `operations/skills/change-request/SKILL.md`, and it creates a structured change management request with impact analysis, risk assessment and a rollback plan.

She installs the plugin:

```bash
claude plugin marketplace add anthropics/knowledge-work-plugins
claude plugin install operations@knowledge-work-plugins
```

The skill takes one argument, hinted as `<change description>`, so she types the command and describes the change after it:

```
/change-request replace the handheld scanning software in the warehouse
```

The plugin is designed primarily for Cowork, Anthropic's agentic desktop application, and also works in Claude Code.